Nadia, a sales engineer at a payments company, wants drafts produced for a long customer questionnaire. Before she relies on them, she asks how she would kick off the drafting, check on it, collect the output and see what content is behind it.

The Loopio plugin for Claude connects Claude to Loopio, an AI-powered RFP and proposal response platform. Its Claude Marketplace listing includes four answer-generation tools:

```
start_generate_answer
get_generate_answer_status
get_generate_answer_result
list_generate_answer_sources
```

By name, they line up with her four questions: starting generation, getting its status, getting its result and listing sources. The listing also says that users can track progress and review results, with visibility into the content sources that answers are drawn from. Nadia's company must hold an active Loopio subscription.